**When a hook can't start on a call from code**

Suppose a `PreToolUse` hook breaks while checking a tool call that Claude's JavaScript made in Claude Code's experimental Code Mode, perhaps because it can't start at all. On releases older than v2.1.329, the call is refused with an error. Newer releases can show the same error if feature-flag fetching was turned off partway through the session. The debug log is where you find the failure so that you can correct it. The error text for this situation is `the hook failed`.